Beginning with trusted sites, watching closely when a task has real consequences, and halting as soon as something seems wrong are the recommended precautions for Claude's built-in browser in Claude Desktop. They are needed because a webpage can carry concealed instructions meant to pull Claude off course, and the safeguards only lower that danger without eliminating it. This threat, which faces every AI agent operating a browser, is called prompt injection.